**Customer connections don't move between OAuth apps**

The customer connection in Linked billing links one customer's Claude organization to one OAuth app, which is a product's registration in the Claude Console. Through it, the customer pays for the Claude usage in that product. The connection functions with the app that the customer linked and with no other, so a product should run Linked billing from a single production app for as long as it offers the feature. Linked billing is part of Claude Platform OAuth, a beta service whose endpoints, parameters and behavior can change.